Volunteers take turns maintaining an amateur-radio club's contact log, a small Go web app. One of them is writing setup notes for a new feature that has Claude summarize each contest weekend, and she wants the dependency steps written down exactly so that the next person can copy them.

Two lines cover it. The Anthropic Go SDK, the library for calling the Claude API from Go, is installed with this command:

```bash
go get github.com/anthropics/anthropic-sdk-go/v2
```

Each file that uses the library then imports the same path:

```go
import (
	"github.com/anthropics/anthropic-sdk-go/v2" // imported as anthropic
)
```

Although the path ends in `/v2`, the package name in code is `anthropic`, so calls read like `anthropic.NewClient()`. Her notes also mention that the library requires Go 1.25+.